The monthly bill for a research agent keeps climbing, and Oren, who manages the engineering budget at a market-data startup, notices that the costly requests are the ones where Claude uses many tools. He wants training he can assign to the team rather than guessing at fixes.

Claude Academy's course "Tool use with the Messages API" devotes a group to this, named "Costs of tool-heavy requests". Its lesson is "Cut the cost of tool-heavy workflows". It is the lesson right before the course quiz, coming after the material on reliable calls, parallel and streamed tool calls, and the tools Anthropic provides. Oren can point his developers to the course at academy.claude.com and have them take that lesson on spending.